The C# SDK for the Claude API is Anthropic's official SDK for that language. It supports tool use through the Messages API, so a C# program can define tools for Claude to call. It also integrates with the `IChatClient` interface from Microsoft.Extensions.AI, and that integration includes function invocation. A third capability is Managed Agents, which the C# SDK supports in beta.